`POST /v1/agents` in Claude Managed Agents (beta, `anthropic-beta: managed-agents-2026-04-01`) accepts the built-in toolset and MCP tools on one agent. The raw HTTP body below has `name`, `model`, `mcp_servers` and `tools` at the top level. Its `agent_toolset_20260401` entry disables `web_fetch` and `web_search`; enable them only when the job needs the web. The `auto` permission policy can pause a call for your approval. Answer `deny` when nobody is watching the run, and never `allow` every paused call.

```json
{
  "name": "MCP Agent",
  "model": "claude-opus-5-6",
  "mcp_servers": [
    { "type": "url", "name": "my-tools", "url": "https://my-mcp-server.example.com/sse" }
  ],
  "tools": [
    {
      "type": "agent_toolset_20260401",
      "default_config": { "permission_policy": { "type": "auto" } },
      "configs": [
        { "name": "web_fetch", "enabled": false },
        { "name": "web_search", "enabled": false }
      ]
    },
    { "type": "mcp_toolset", "mcp_server_name": "my-tools" }
  ]
}
```